# Alert routing table for workload authorization grant errors

An application built on Claude Managed Agents can use a `wag` vault credential (a workload authorization grant, in beta) so that an agent reaches an MCP server as itself. Anthropic signs a short-lived grant, trades it at the server's authorization server for an access token, and calls the MCP server. When Anthropic can't obtain a valid token, or the MCP server rejects the token, the signal depends on the moment of failure.

| Moment | Event | Detail to match |
| --- | --- | --- |
| Connecting; grant or token refused | `session.error` | `mcp_authentication_failed_error` |
| Connecting; token endpoint unavailable | `session.error` | `mcp_connection_failed_error` |
| During a tool call | `agent.mcp_tool_result` | `is_error` set (`isError` in Java and PHP, `IsError` in C# and Go) |

The first two rows deserve their own alert. A connection-time failure doesn't end the turn: the session proceeds without that server's tools, so a finished turn isn't evidence that the server was reached.

Retry logic should follow three rules.

1. Sending the session another message is how you try again.
2. Once the authorization server refuses a grant, Anthropic backs off before sending another. That backoff also applies to new sessions, so opening fresh sessions in a loop gains nothing. Replacing the credential is the way to request a new token immediately.
3. Anthropic caps the number of grants it signs for your organization in each minute. Above that cap, calls that need a new token fail until the next minute, so an automated retry should wait for it.